Add RBAC Group Member, a Claude API endpoint for Claude Enterprise organizations only, takes two IDs, both strings. The path parameter `rbac_group_id` is the ID of the RBAC Group. The body parameter `user_id` is the ID of the User being added.

```
POST /v1/organizations/rbac_groups/{rbac_group_id}/members

{
  "user_id": "user_01WxYzAbCdEfGhJkMnPqRsTu"
}
```

The group has to be one whose membership the API can modify, which rules out groups provisioned by an identity provider (source type `"scim"`).